An aquarium-supply shop has two codebases that need Claude: a Python notebook that drafts care sheets and a Rust service that answers stock questions. The owner searches for separate Google Cloud packages to install for each.

With Claude Models on Google Cloud (Anthropic managed), the Claude API reached through a Google Cloud project, both languages switch the client on as an option of the main `anthropic` package. Python uses an extra named `google_cloud`, which provides `AnthropicGoogleCloud`:

```bash
pip install -U "anthropic[google_cloud]"
```

Rust uses a crate feature named `google-cloud`, which provides `google_cloud::Client`, and adds `tokio` with two features:

```bash
cargo add anthropic --features google-cloud
cargo add tokio --features macros,rt-multi-thread
```

The spelling differs: an underscore in the Python extra, a hyphen in the Rust feature. Both clients are in beta, and each one resolves Google credentials and builds the base URL.